**Our identity provider does OpenID Connect Discovery. I assumed RFC 8414 was the only option for MCP, so are we stuck?**

No, RFC 8414 is not the only option. Authorization in the Model Context Protocol (MCP) lists OpenID Connect Discovery 1.0 as the alternative to RFC 8414, the Authorization Server Metadata specification. The step concerned is the one in the OAuth flow for HTTP-based transports where the MCP client retrieves the metadata of the authorization server (the service that issues tokens) to learn its endpoints and capabilities.

Your provider still has to meet the other requirements of MCP authorization. When you test, open its metadata and confirm that `code_challenge_methods_supported` is there. Some clients work without that field, and others refuse to connect.